**Output-side cost as the fallback signal**

Output-side cost takes on more weight in a Claude API effort sweep when caching turns out uneven. Running the whole sample in a stable order at each `output_config.effort` level is meant to keep cache reads comparable, but cache usage can still differ materially between settings. In that case the report should state the discrepancy openly, and the comparison should lean on output-side cost.